**Accepted advisors for Opus 4.7 and later, Sonnet 5.5 and Sonnet 5.6**

Claude Code's deprecated advisor tool pairs the main model with a second model that Claude consults at key moments. For these main models, the accepted advisors are:

| Main model | Accepted advisors |
| - | - |
| Opus 4.7 or Opus 4.8 | Fable, Opus 4.7 or later, Sonnet 5.5 or later |
| Sonnet 5.5 | Fable, Opus 5 or later, Sonnet 5.5 or later |
| Sonnet 5.6 | Fable, Opus 5 or later, Sonnet 5.6 |
| Opus 5 or later | Fable, Opus 5 or later |

Sonnet 5.5 advising Opus 4.7 or Opus 4.8 needs v2.1.287 or later. Fable requires Fable access.